Sorting a Zoom request and implementing it are treated as two separate jobs in the partner-built Zoom plugin for Claude. Triage, meaning the initial sorting of a query, comes first and belongs to one skill, and implementation is then routed to specialized skills such as `zoom-oauth` or `zoom-rest-api`. The skill assigned to triage is `zoom-general`. This division is laid out in the reference file titled "Interview Answer: Routing with zoom-general", part of the plugin in the anthropics/knowledge-work-plugins repository on GitHub.